**Q: Writing form validation for an internal tool that creates Claude Managed Agents agents. Which inputs must I mark mandatory?**

Mark two: `name` and `model`. `name` is a human-readable string, and `model` is the Claude model ID that the agent runs on. The smallest valid body for `POST /v1/agents` is therefore:

```json
{
  "name": "Release notes drafter",
  "model": "claude-opus-5-6"
}
```

Seven other fields can be left blank in your form:

- `system`: the system prompt
- `tools`: toolsets and custom tools
- `mcp_servers`: MCP server connections
- `skills`: skill references, up to 500
- `description`: text describing the agent
- `multiagent`: subagents, dynamic workflows and the advisor
- `metadata`: arbitrary key-value pairs

Let your validator accept either a string or an object for `model`, since both forms are allowed.